**Two offices, two outcomes from a rejected header**

Ingrid oversees Claude Desktop for two offices, each with its own LLM gateway. After she enables the 1M-token context window, one office's sessions keep working but at the smaller size. In the other office, the very first message fails.

Both gateways reject the `context-1m-2025-08-07` value in the `anthropic-beta` header, and the wording of the error decides what happens next:

- **A `400` whose message contains `context-1m-2025-08-07`:** the session sends the request again without the value and assumes a 200K-token window.
- **A `400` with only the gateway's own text, such as `upstream rejected the request`:** the session doesn't remove the value, and the user's first message fails.

Ingrid should read the error that each gateway returns. Wherever she uses `supports1m` or marks a model as 1M, the gateway needs to accept the value.